**Pre-Send Checklist for a Claude API Cost-Optimization Report**

Run through these checks on the output of `/claude-api cost-optimize` before it goes to the project owner. A lever here means a single cost-cutting measure, such as caching a static prefix or clearing old tool results.

**Layout.** Confirm that the report opens with scope, quality bar, baseline, platform and the pages fetched with their dates. The token profile follows, then the ranked shortlist, the proposed changes, the skipped levers with reasons, and finally the next step or approvals needed. That closing part holds a measurement budget ask, an eval prerequisite, or "no changes recommended". The order and the required columns are fixed, and the rest is flexible.

**Shortlist columns.** The table header should read:

```
Lever | Type (free win / tradeoff) | Savings ceiling | Data source (measured / usage logs / code estimate)
```

A free win lowers cost without lowering output quality, while a tradeoff exchanges cost for intelligence. Check that every savings ceiling is stated in the unit tier that the available data supports.

**Diff boundaries.** Count the diffs and count the levers being changed, and expect them to match. A diff that adds a cache breakpoint and also lowers `effort` needs splitting, because a shift in cost or pass rate could not be traced to either one.

**History edits.** Look for any lever that edits conversation history, `system` or `tools`. If one is present, Anthropic's Preserved thinking page is required reading, and it governs which history edits are valid. On models that run the preserved-thinking check, a client-side edit of earlier turns invalidates later thinking.